The Claude Academy tutorial "What does AI know about me?" pairs its account of where shared information goes with a point about control. At every point along the path that information travels after a person gives it to an AI, there is usually a setting that puts the user in charge. The tutorial says "usually," not always.